# Launch review minutes: fallback list for the photo inspection agent

**Proposal.** Add a `fallbacks` list so that the API retries classifier-refused requests on models we name.

**Platform and model.** Server-side fallback is in beta on the Claude API and on Claude Models on Google Cloud (Anthropic managed). It supports `claude-sonnet-5-5`, `claude-sonnet-5-6`, `claude-opus-5`, `claude-opus-5-5`, `claude-opus-5-6`, `claude-mythos-5-1`, `claude-mythos-5-2`, `claude-fable-5`, `claude-fable-5-1`, and `claude-fable-5-2`. The agent requests `claude-sonnet-5-5`. Accepted.

**Candidate models.** Each must be among the requested model's permitted fallback models. Two names that resolve to the same model through an alias count as duplicates, whether of each other or of the requested model. The API validates the request against all named models before the first runs, as though it were sent directly to each with settings resolved. The agent forces its report tool, so every candidate has to accept forced tool use.

**Mid-conversation changes.** The agent sends them, so each listed model needs `system` message support. Claude Sonnet 5 was struck from the list for lacking it. Per-message effort is a `system` message and is bound by the same rule. One reviewer noted that Claude Opus 4.8 ignores per-message effort and reports no error.

**Photos and async tools.** Images carry `"oversized_image": "error"`. With a list, they are checked in advance against every listed model, and the target size in the error fits them all. Async tools must be supported by each listed model. Default routing (`fallbacks: "default"`) is more lenient: it skips models without async tools and drops any that would resize the image.